The Formative Check in the science teacher plan of Anthropic's `k12-lesson-differentiation` skill has two required elements. The first is a mid-lesson checkpoint during the investigation or sense-making phase that names a specific trigger or artifact, such as scanning three notebooks once the observation table is complete. The second is an exit ticket with explicit sort criteria for that lesson's Performance Expectation (PE), using the categories Got it, Almost there and Needs re-teaching. "Circulate and observe" does not pass as a checkpoint, and generic bucket labels without lesson-specific criteria do not pass for the exit ticket.